**Signing in through the OS identity broker, and reusing gateway OIDC fields**

An organization on Microsoft Entra ID can have Claude Desktop on 3P (2.7032.0 or later) sign users in through the operating system's identity broker rather than the browser when reaching Amazon Bedrock by identity provider sign-in. Other identity providers don't have this option. It is enabled by setting `inferenceIdpAuthFlow` to `broker`. Administrators who know the gateway provider's `inferenceGatewayOidc` will recognize the OpenID Connect setup, because the application registration follows the same process and identical fields go into `inferenceIdpOidc`.